To forecast spending on a musical-instrument shop's returns agent, an analyst copies Anthropic's tau2-bench retail cost per task straight into her budget. She should first check what that number contains.

Anthropic ran the retail domain's 114 tasks on the benchmark's public harness against the Claude API. Claude Haiku 4.5 played the simulated user, and Claude Sonnet 5 acted as the natural-language judge. Cost per task adds the agent's tokens and the simulated user's tokens at list prices and leaves the judge out. So it isn't the agent's bill alone, and it isn't the full price of an evaluation run either. For the agent by itself, the first search's figures were $0.135 USD before and $0.047 USD after. The agents measured were earlier models, Claude Opus 5 and Claude Sonnet 5, so a newer model needs her own test.